# Memo to an Engineering Manager: The Order to Cut a Claude API Bill

You asked which changes reduce spend safely and which need a quality discussion. Claude Platform's cost levers fall into two groups: free wins, which leave quality alone, and tradeoffs, which exchange cost for intelligence. This memo covers two free wins, then the tradeoffs.

**Move unattended requests to the Batch API.** A batched request costs half as much on every token, and that includes tokens served from the prompt cache. The price of the discount is time: results can land at any point in a 24-hour window. Anything a person is waiting for must therefore stay interactive. For unattended agent work such as scheduled jobs, backfills and evaluation runs, only prompt caching saves more among the free levers. Batching stacks with most other levers, with three exceptions: fast mode, message threads and Claude Managed Agents sessions.

**Audit prompts against the model in use.** Anthropic tested this on a support-desk evaluation covering two migrations between earlier models:

| Migration | Effect of auditing the prompts |
| --- | --- |
| Claude Sonnet 4.6 to Claude Sonnet 5 | Lower cost per ticket, accuracy unchanged |
| Claude Opus 4.8 to Claude Opus 5 | Cheaper than the unaudited prompts and more accurate, by a margin outside the noise |

**Then consider the tradeoffs.** Five levers position a single model between cost and intelligence:

1. Model choice.
2. Effort, the level (such as `low`, `medium` or `high`) chosen for a request.
3. Re-running failures at a higher setting.
4. Budgets and caps.
5. An elapsed-time clock.

Where to begin depends on one question. If a newer version of your model exists, test that upgrade first. If none exists, begin with an effort sweep, which means comparing effort levels on the model you already run.